On the third of the month, a Java service at a meal-kit company decides whether last month's Claude spend is safe to archive. Its test: the response's refresh time is later than the month's last day, and the project rows sum to the total.

Neither signal proves completeness. The timestamp is `data_refreshed_at` in the Usage and Cost Analytics API (`dataRefreshedAt` in Java and PHP, `DataRefreshedAt` in C# and Go), returned beside `data`. In reports by project and project tag (beta header `analytics-usage-cost-2026-08-24`), a month can be incomplete although this timestamp is after the month's end and the rows add up. Usage and cost can change later under the API's data freshness rules, and no fixed date marks a month as final.

The service should keep archived months replaceable and request them again. The timestamp does help elsewhere: differing values on two responses mean that the data was refreshed between them.